**A crossword prototype that fails twice in the browser**

On her own computer, a puzzle designer loads a crossword clue generator in a browser tab, and the Anthropic TypeScript SDK will not work there, although the same code runs under Node.js.

That is the default. Browser support is disabled to avoid exposing API credentials, and one client option enables it:

```typescript
const client = new Anthropic({ dangerouslyAllowBrowser: true });
```

If her requests then come back with a 401 error, an account setting may be the cause. Some organization and workspace settings, such as zero data retention (ZDR), block browser requests even when `dangerouslyAllowBrowser` is `true`.

For this local work she should use a Developer API key scoped to one workspace with no production data and a short expiration. The released generator should call the Claude API from her own back end, since anyone who opens a page can copy a credential from its code.